Slide content that Claude reads, along with attached files, goes to Anthropic as part of the conversation under a specific setup: sign-in with a Claude account and a direct connection to Anthropic. A user who later clears chat history wipes the browser's local copy, while the messages and files kept by Anthropic remain. The add-in that works this way is Claude for PowerPoint.